**A teammate told me Claude's organization webhooks are generally available and need no special header. True?**

No. Organization webhooks, the feature that lets Anthropic send events about your organization to a URL you register, have beta status on the Claude API. Their beta header value is `webhooks-2026-10-07`:

```
anthropic-beta: webhooks-2026-10-07
```

Copy the value exactly, including the date. The requests themselves go to the Admin API under `/v1/organizations/webhooks`.

The header and access are separate matters. Your organization must also have organization webhooks turned on, and an organization without them gets a `404` in response to these requests.